A release engineer's bot posts build results with a colored stripe down the side, and he picked the shades at random. Teammates say they cannot tell a failure from a routine notice at a glance.

The Zoom plugin's message card reference, in the anthropics/knowledge-work-plugins repository, recommends semantic colors for Zoom Team Chat chatbot cards, meaning that each color carries a meaning. Green `#10b981` is for success, red `#ef4444` for errors or destructive actions, blue `#3b82f6` for info, and orange `#f59e0b` for warnings. The reference advises against using random colors without meaning.

The stripe comes from `sidebar_color`, a hex value on the `section` component that groups content. A failure notice takes red:

```javascript
{
  "type": "section",
  "sidebar_color": "#ef4444",
  "sections": [
    { "type": "message", "text": "Database connection failed" }
  ]
}
```